Counter staff at a tool rental shop have agreed to try the Claude support bot, but they need a chat window, and the developer has only a `ChatBot` class that wraps the Anthropic SDK calls.

Anthropic's customer support agent guide test-deploys its bot with Streamlit. A `main()` function in `app.py` sets up the chat interface, in outline:

```python
import streamlit as st
from chatbot import ChatBot


def main():
    st.title("Chat with Eva, Acme Insurance Company's Assistant🤖")
    # set up session state, show the history, handle new input


if __name__ == "__main__":
    main()
```

One command starts it:

```bash
streamlit run app.py
```

Streamlit is a Python framework, so this interface is Python only. If the shop later moves to another language, the `ChatBot` class is the piece that can be ported to any language.